**I planned to run OCR on images inside our Inference hooks prompt handler. Where in the payload is the image?**

It isn't there. For Claude Enterprise Inference hooks, the prompt frame (the payload your AI security server gets for a `prompt` event) can hold an attachment's metadata and extracted text, but never raw file bytes or raw image bytes. Your handler has no image to process, so prompt checks don't inspect image-only content; a screenshot of a document is the typical example. Ordinary documents come with a caveat of their own: the transcript might hold only the parts that Claude reads as text, so what your server evaluates may be less than the full document.